**My plan for splitting a code review among subagents: chop the file into 50-line chunks, one agent per chunk. Reasonable?**

The granularity guidance in Anthropic's Python orchestration mode example for the Claude API points the other way. Its `Workflow` tool description says to scope each subtask to a distinct concern, component or question instead of dividing by line or by file section. For a parser, that might mean one subtask on error handling and another on input validation.

The count should scale with what the user asked for. A focused review of a module of a few hundred lines rarely needs more than about ten subtasks, whereas a broad audit of a large codebase can justify a higher number.